Deciding where code should execute is the choice behind Claude Code's four environment options. Code that runs on one's own computer points to Local, the default, or to Remote Control when a browser should control the work. Code that runs on a dev box or personal VM reached by remote login points to SSH. Code that runs on VMs managed by Anthropic, or on environments an organization hosts itself, points to Cloud. Each option carries different tradeoffs for where execution happens.